When a task is running in the foreground in Claude Code and you want it moved to the background, press Ctrl+B. The chord Ctrl+X followed by Ctrl+B does the same job. Both shortcuts are defaults for one action, and they apply in the keybinding context that is active during a foreground task. In `~/.claude/keybindings.json`, that context is named `Task` and the action is named `task:background`.